**What does working in Claude Design look like from start to finish?**

Claude Design puts a canvas next to your conversation: you describe what you want, and Claude generates a working design on that canvas. A typical project runs in this order:

1. Start a design from a conversation or the Artifacts tab.
2. Attach or import the design system Claude should build with.
3. Add relevant context, such as screenshots or a codebase.
4. Describe what to build.
5. Review what appears on the canvas.
6. Refine it through chat, direct canvas edits or inline comments.
7. Export or share the result.